**Who does the work inside a dynamic workflow run**

Dynamic workflows are a feature of Claude Managed Agents (beta, header `managed-agents-2026-04-01`). With them turned on, a session's agent can write a workflow and start a run that handles a job with many pieces, such as hundreds of documents. The work happens in threads, which are context-isolated event streams with their own conversation history. The server creates session threads for a run as the workflow needs them.

Each thread runs one of two kinds of agent. The first kind is an agent named in `workflows.predefined_agents`. It keeps its own configuration, in the same way that a roster agent does when a coordinator delegates a task to it. The second kind is an agent that the workflow defines. Its system prompt comes from the workflow, and its model is the session agent's model. It receives the session agent's `tools`, `mcp_servers` and skills, and those tools keep their permission policies. Today it receives all of them, but the API doesn't promise that. When there is no `predefined_agents` list, every agent in the run is of the second kind.

The client's view of a run is its events. It doesn't see the workflow itself or the agent's calls that start and manage runs. The `workflow_run.*` events arrive on the primary thread's stream, and listing the session's events returns them too. For example, `workflow_run.created` carries a `workflow_run_id` that starts with `wrun_`, along with the run's name, description and declared phases, and `workflow_run.status_ended` is always the run's last status event. No webhooks exist for these events.